**Architecture memo: keeping a cache of plugin installation settings fresh**

Our portal caches who can use each organization-owned plugin, using data from the Claude Enterprise Plugins API. The proposed invalidation rule was to refresh a plugin when its `updated_at` changes. That rule misses removals.

An installation setting is a value (`required`, `auto_install`, `available` or `not_available`) held for the whole organization or for one group. Removing one does not touch the plugin's `updated_at`; the record of the change goes to the Activity Feed.

For removals the portal makes itself, evict from the response. With the Python SDK and the `write:plugins` scope:

```python
client = anthropic.Anthropic()

removed_setting = client.organization.plugins.installation_settings.remove(
    "rbac_group_01F3xQqQzXyWvUtSrQpOnMlK",
    plugin_id="plugin_01Hq3vX8kZcN2mB7pR4tY9wL",
)
```

The result is a `plugin_installation_setting_deleted` object. It has no `id`, so the cache key is the pair `plugin_id` and `target`. Here `target` names the group; after an organization-wide removal it is `{"type": "organization"}`.

That second case creates a new dependency. Once the `organization` setting is gone, `organization_installation_preference_inherited` is `true`, and the plugin takes its marketplace's default, now and whenever the default is changed later. Cached group entries remain valid, since group settings are not affected.

The cache therefore also stores each marketplace's `default_installation_preference`. In an organization marketplace this is the organization-wide value for all plugins without their own setting, and it is `not_available` if no default was ever chosen. Personal marketplaces return `null` for the field, so the column must accept it.